A Claude Tag Bundle's contents include instructions, repositories, plugins, credentials, and domains, and people edit them in claude.ai. Claude Tag read-only mode leaves this editing open to certain roles. An organization owner or a Claude Tag admin can create a Bundle or change what it holds, and some other people can make limited changes. Each of these edits can affect what Claude can use in a channel. The Claude Tag API that the mode accompanies is a beta for Claude Enterprise organizations only.